# Lecture notes: what adaptive thinking loosens on Claude Sonnet 4.6

Extended thinking on the Claude API is switched on with `thinking={"type": "enabled", "budget_tokens": 10000}` in the Anthropic Python SDK. It comes with firm rules about turn structure, and most of them relax under adaptive thinking.

1. **Timing.** Extended thinking has Claude think at the start of each assistant turn. Adaptive thinking happens when the request calls for it.
2. **Final assistant turn.** It must open with a thinking block under extended thinking. Any block type may open it under adaptive thinking.
3. **Interleaved thinking**, meaning thinking between tool calls. Extended thinking offers it only with a beta and only on certain models. Adaptive thinking always makes it possible, so delete `interleaved-thinking-2025-05-14` from the request's betas.
4. **Forced tool use.** Extended thinking returns an error. Under adaptive thinking the result depends on the model, so it cannot be assumed to work everywhere.

The migrated call keeps the model, `max_tokens` and messages of the budgeted version:

```python
client = anthropic.Anthropic()

response = client.messages.create(
    model="claude-sonnet-4-6",
    max_tokens=16000,
    thinking={"type": "adaptive"},
    output_config={"effort": "high"},
    messages=[{"role": "user", "content": "Which is larger, 3/7 or 5/12?"}],
)

for block in response.content:
    if block.type == "text":
        print(block.text)
```

The loop follows from rule 1. A response may or may not contain a thinking block, so the code selects blocks by `type`. A parser that counts on thinking in every response has to be rewritten along these lines.